A sales operations specialist is linking outreach to companies and finds the data untidy: some rows carry full web addresses, some have only a personal mailbox, and one contact recently changed jobs. Path A of the roi-attribution skill, part of the partner-built Common Room plugin, matches rep actions to CRM accounts by domain and gives Claude rules for cleaning each row.

Claude lowercases the domain and strips any scheme, `www.` or path, so `acme.com/legal` becomes `acme.com`. Free-mail domains are dropped. The match runs on `domain`, which is the company. Claude falls back to the domain of `contactEmail` only when `domain` is null, and it labels such matches weak, because for job changers the email address often belongs to the previous employer. Rows that have neither value are counted.